**Continued response has no thinking, though the request asked for it**

*A `claude-opus-5-6` request with `thinking` was refused mid-sentence. I redeemed the fallback credit token and continued on the fallback model, which went straight to text. Did I break something?*

No. In the fallback credit beta, what ended the partial output determines whether thinking runs in the continued response. Thinking stays on only when that output ended with a server tool result or an MCP tool result. In every other case, including a cutoff in the middle of a sentence like yours, the fallback model picks the text up directly.

Don't drop `thinking` from the retry just because no thinking appeared. It is among the fields that must match the refused request, apart from a few specific exceptions.